Only the workflow runs that you mean to trust should get through a Workload Identity Federation rule for GitHub Actions and the Claude API. An example rule narrows things down with three conditions. The subject prefix is `repo:your-org/your-repo:ref:refs/heads/main`, the audience is `https://api.anthropic.com`, and the repository owner is `your-org`. In JSON they become the following fields:

```json
{
  "subject_prefix": "repo:your-org/your-repo:ref:refs/heads/main",
  "audience": "https://api.anthropic.com",
  "claims": { "repository_owner": "your-org" }
}
```

This object is the value of `match` in the Anthropic federation rule.